pdftoppm is the poppler-utils tool that converts PDF pages into image files. The pdf skill's REFERENCE.md in Anthropic's anthropics/skills repository gives three uses. `-png -r 300` produces PNGs at resolution 300. Adding `-f 1 -l 3` restricts conversion to pages 1 through 3, paired in the example with `-r 600` for high resolution. `-jpeg -jpegopt quality=85` produces JPEGs with a chosen quality, here at `-r 200`.

```bash
pdftoppm -png -r 300 document.pdf output_prefix
pdftoppm -png -r 600 -f 1 -l 3 document.pdf high_res_pages
pdftoppm -jpeg -jpegopt quality=85 -r 200 document.pdf jpeg_output
```